**Q: Where can I read which cryptographic standards, FIPS for example, apply to Anthropic's CMEK?**

Anthropic covers them in its CMEK whitepaper, which is published in the Trust Center at https://trust.anthropic.com/resources. CMEK stands for customer-managed encryption keys: your own key, held in AWS KMS, Google Cloud KMS, or Azure Key Vault, wraps (encrypts) the data keys Anthropic uses to encrypt your stored data. For questions about standards such as FIPS in that design, open the Trust Center's resources and look for the CMEK whitepaper.